Months ago, a print-shop ordering team edited the `x-server-mounts` list in its `docker-compose.yml`. Now it has a new `agent-identity` directory holding `signing-key.pem` and must get the key into the server's container without losing that edit.

For agent identity (signed tokens that name each agent) on a Docker Compose deployment of self-hosted Claude Managed Agents, there are three steps:

1. If the archive has a `compose` directory, run `mv agent-identity compose/agent-identity`.
2. In `docker-compose.yml`, delete the `volumes: *server_mounts` line of the `cma-server` service and uncomment the `volumes:` block below it.
3. In the directory that holds `agent-identity`, run `sudo chown -R root:root agent-identity`. Skip this step on Docker Desktop on macOS or on rootless Docker.

The old edit needs attention in step 2. The `cma-server` service no longer reads `x-server-mounts` afterward, so the team makes the same change in the uncommented block.